An admin on a Claude Team or Enterprise plan can begin single sign-on (SSO) setup right away, while an admin of a Claude Console organization may have a prerequisite to handle. The difference comes from the entity that holds SSO settings. Enterprise organizations receive it automatically at setup, Team organizations receive it automatically when they first start domain setup (whether or not SSO ever gets turned on), and Console organizations don't receive it automatically at all. This entity is the parent organization.